Two separators control keyboard input in the Claude Messages API browser toolset. A space lines presses up one after another, so "Backspace Backspace Delete" is a sequence of three. The plus sign joins modifiers to a key to form a chord, with "ctrl+a" and "cmd+shift+p" as examples. Keys can be given by common names, among them "Return", "Tab", "Escape" and "BackSpace". The action that reads this syntax is `key`, and its input is a `BrowserKeyInput` object.

```json
{
  "text": "Backspace Backspace Delete"
}
```